Claude pushes a fix to a pull request, but the test suite never starts, so a backend developer has been adding a small commit by hand each time to wake it up. Her workflow for the Claude Code GitHub Action contains the cause:

```yaml
- uses: anthropics/claude-code-action@v1
  with:
    anthropic_api_key: ${{ secrets.ANTHROPIC_API_KEY }}
    github_token: ${{ secrets.GITHUB_TOKEN }}
```

GitHub doesn't trigger workflows on commits made with the default `GITHUB_TOKEN`. Passing that token to the action therefore stops CI from running on Claude's commits.

There are two fixes. She can delete the `github_token` line, and the action then authenticates as the Claude GitHub App. Alternatively, she can keep the input and pass a custom app token in place of the default one. If CI still doesn't start, she should check that its triggers include events such as `push` or `pull_request`.